An agricultural cooperative registers one tool server per member farm, all on the same connection to Claude. The count stands at 99 when a developer prepares to add another farm plus its OAuth login service, expecting that any overflow would affect only the newest entry.

The damage would be wider. A Claude Enterprise MCP tunnel allows 100 routes, and every route counts, including any for an OAuth authorization server. This change adds two, for a total of 101. Above 100, the stack's tunnel client can't connect, and none of its routes work, so all the farms would lose access together.

Before deploying, the developer should count routes with the authorization servers included, then remove unused ones or put new farms on another tunnel. An organization can have up to 10 tunnels that aren't archived.